**Checking every branch for one book title**

A bookstore chain's assistant has a tool that reports stock for a single branch. Asked where a rare title can be found, the agent calls the tool for one branch, goes back to the model, calls it for the next branch, and repeats across eighty stores. Most of the wait is the repeated return to the model.

Programmatic tool calling on Claude Platform is built for this shape of work. It lets Claude call your tools from code in the code execution container, the environment where Claude's code runs, instead of making one model round trip for each call. A round trip is one pass back through the model between tool calls.

For the bookstore, Claude can write code that loops over the branches and calls the stock tool from inside that code, so eighty lookups no longer mean eighty trips.